Rosa manages a small events company. She added Claude to her team's channel, but its help feels generic: it doesn't know where the vendor list lives, it misses the team's habits, and it only moves when someone asks.

Claude Tag, which lets Claude work in a team's channels, has four features that address these gaps, and each teaches Claude something different. Connections show Claude which tools the team uses and what information is at hand. Corrections, kept through memory and channel instructions, teach it how the team thinks. Untagged replies teach it when to act on its own initiative. Routines teach it when to start work without being asked.

Rosa can match each complaint to a feature. She connects the tools that hold the vendor list, corrects Claude on team habits so the pattern is saved, and uses untagged replies and routines for the initiative she is missing.